A consultant drafting a checklist for a retail client needs to say what an automated support agent should do beyond answering questions.

Anthropic's case study on Intercom offers a structure, which it calls the four pillars of high quality AI support. Intercom integrated Claude into its AI agent Fin around these four capabilities. Knowledge means Fin uses a company's entire knowledge base to generate accurate answers. Behavior means Fin matches each business's communication style, keeping a consistent tone of voice while following specific policies and procedures. Actions means Fin can take concrete steps on behalf of customers, from processing refunds to managing account changes. Insights means Fin provides visibility across the entire support operation through AI-generated analytics, which helps businesses identify areas for improvement.